Substantive case analysis in Anthropic's `legal-clinic` plugin for law school clinics goes in the intake, memo and status files. Document drafts have their own separate case folders, while privileged attorney-only notes remain in whatever the clinic already uses for internal case notes. None of these three kinds of material is placed in the folder that holds the per-case client communication logs, which is named `client-comms/`.